# Decision Guide: Does the US Utility Patent Workflow Apply?

Before any claim chart is drawn up, the patent mode of the infringement-triage skill (ip-legal plugin, Anthropic's claude-for-legal repository) has two questions to settle. A claim chart is a table that maps the elements of a patent claim to an accused product.

**Question 1: What prefix does the patent number carry?**

- *No `D`, `RE` or `PP` prefix.* The utility patent workflow assumes exactly this case, so Claude may proceed with it.
- *A `D` prefix, such as `D712,345`.* This is a design patent, and the skill tells Claude to stop before the utility workflow. Because the figures and the accused product are not directly visible to Claude, the design triage largely asks for materials and frames the analysis. Claude requests every patent figure with its broken-line disclaimers, comparable-angle photographs of the accused product, and whatever prior art designs the user is aware of.
- *An `RE` prefix.* A reissue is treated as the utility patent it reissued, with reissue-specific defenses flagged.
- *A `PP` prefix.* A plant patent is routed to plant-patent counsel, since the skill does not analyze it.

**Question 2: Is any non-US jurisdiction in scope?**

- *No.* The US framework is the one the workflow uses.
- *Yes.* The skill states that the US claim chart does not transfer to other patent systems, and it lists the all-elements rule, the doctrine of equivalents, prosecution history estoppel and §284/§289 damages as parts of that framework. Claude is to say that it can flag issues a US analysis surfaces, while the infringement and validity calls require jurisdiction-specific review. The scripted example reads: "A product manufactured in China and sold in the EU needs CNIPA and EP analysis, not a US claim chart."